Fatima's budgeting dashboard for a community theater is showing the wrong thing. Her program displays the first piece of each Messages API response, and the treasurer now sees a command where the ticket revenue conclusion should be.

The cause is the order of the response. Her request uses code execution, the tool that lets Claude write Python, run it in a container on Anthropic's side, and answer from what it prints. In a code execution response, Claude's answer comes after the commands that Claude ran. Fatima's program should look past those commands and display the answer that follows them.

She should also check `stop_reason` before showing anything. A value of `pause_turn` means the API paused a long-running turn, and her code needs to send the response's content back as an assistant message, with the same tools, for Claude to continue.